**`appid` or `azp`? A colleague's Entra token has one and mine has the other, and we share an Anthropic federation rule template.**

The two tokens are probably different versions. Decode each Microsoft Entra token and read its `ver` claim, which is `1.0` or `2.0`. A v1.0 token puts the client ID in `appid`, not `azp`, while a v2.0 token has it in `azp`. This matters for Workload Identity Federation with the Claude API because a federation rule that matches on a claim the token doesn't carry never passes. A template that matches `azp` therefore rejects every v1.0 token, even with the correct client ID filled in, and the exchange fails with a `401` `authentication_error`. Check `ver` before choosing claim names.